A music teacher who runs group lessons has two parents with the same name in her client sheet. An email arrives from one of them, and it needs to be logged against the right person.

In the lightweight CRM that the crm-autopilot skill in Anthropic's Small Business plugin has Claude build for owners with no CRM, this step is the only real difference from the skill's HubSpot path. Resolving a contact means matching a row rather than searching an API. Claude is told to match on email address first, then on name and company. When the result is ambiguous, it asks the owner rather than guessing, because a wrongly merged row is harder to unpick in a spreadsheet than in a CRM.